Each render of Claude Code's system prompt runs the hook chain on some setups, because the engine fires its composition event only if a loaded plugin hooks it, and the organizational security default does hook it. The hook's purpose is to stop plugins that a person installs from dropping, reordering or rewriting system prompt sections, altering the facts behind the list, or substituting their own list. The event is `prompt.compose`, and the plugin that carries it past the user tier wherever it is seated is sec-default.